**How to Launch and Manage a Campaign with the AdWhispr Ads Plugin for Claude**

AdWhispr Ads is a Claude marketplace plugin that can launch ad campaigns from chat. These steps follow the workflow described in its listing.

1. **Connect an ad account.** Link your own Meta, Google, or TikTok ad account via OAuth. This authorization is done once. The plugin's account tools include `connect_ad_account` and `list_ad_accounts`.

2. **Choose a campaign type.** The options are Google Search, Performance Max, TikTok video, and Meta single-image or carousel ads from your own creative library. The launch tools are `launch_campaign`, `launch_search_campaign`, `launch_pmax_campaign`, `launch_tiktok_campaign`, and `launch_meta_ad`. Two further tools have names that refer to cloning ads: `clone_tiktok_ad` and `launch_cloned_ad`.

3. **Preview and confirm.** According to the listing, campaign creation includes a preview-and-confirm step, and every campaign is created in a paused state.

4. **Resume it when you are ready to spend.** The listing states that nothing spends until you explicitly resume the campaign. A newly created campaign therefore still needs that instruction from you.

5. **Check the results.** You can read ad performance by asking in the conversation. The tool list includes `get_account_performance` and `list_campaigns`.

6. **Adjust as needed.** Budgets can be changed conversationally, and campaigns can be paused or resumed the same way. `pause_campaign` is among the listed tools.